Compliance Archival is the pattern that the partner-built Zoom plugin (anthropics/knowledge-work-plugins) gives for archiving a meeting's AI-generated content. Its function uses `Promise.all` to fetch three things in parallel: the summary, the transcript and the AI Companion conversation archives. All three are saved to a compliance store along with the meeting ID and an `archivedAt` timestamp.

```javascript
async function archiveMeetingAIContent(meetingId) {
  const [summary, transcript, archives] = await Promise.all([
    getMeetingSummary(meetingId),
    getMeetingTranscript(meetingId),
    getConversationArchives(meetingId)
  ]);
  
  await complianceStore.save({
    meetingId,
    summary,
    transcript,
    aiConversations: archives,
    archivedAt: new Date()
  });
}
```